**Q: Our group has a couple dozen subsidiaries and a plain text list gets long. Is there a better view in the entity-compliance skill?**

With that many entities, Claude is told to offer you one. The entity-compliance skill of the corporate-legal plugin (anthropics/claude-for-legal) instructs Claude to offer a dashboard when the compliance tracker covers more than about 10 entities, or any time the user asks. The offer is shaped for this output in three parts. It has counts by filing status (overdue, due soon, filed and unknown), counts by good-standing state, and a sortable entity table showing jurisdiction, filing type and next due date. A smaller company can still get the dashboard by asking for it.